Before approving any add-on for staff laptops, Devon, an IT administrator at an architecture firm, asks three questions: what runs, where the files go, and which outside address is contacted. An engineer has asked for a tool that lets Claude ring her phone.

That tool is /call Me, a plugin in the Claude marketplace through which Claude calls or texts a user's iPhone or Android phone. Its listing answers each question. The plugin runs a local MCP server (a server that runs on the user's own machine), hooks (pieces that run at set moments, such as when a session starts), and background monitors. It keeps its files in `~/.aiphone`. According to the listing, it contacts only callmemcp.com.

Devon records those points in the approval notes and marks the network claim as the listing's own statement.